An Agent SDK `interrupt()` call doesn't state who sent it, so Claude Code reports it the same way as a person stopping the turn: as `user`. A stop caused by a hook, plugin, permission check, or service is labeled `system`, and a PermissionRequest hook setting `interrupt` to `true` is one example. When Claude running in a different session ends the turn, the label is `session`. These labels are the values of the `source` field passed to `Interrupt` hooks, an event that requires Claude Code v2.1.335 or later.